**The `file` tuple in `client.files.upload`**

The `file` argument of `client.files.upload` in the Anthropic Python SDK takes three items for a PDF: the filename, a binary file object and the MIME type. The call returns an object whose `id` serves as the `file_id` in a `document` block.

```python
import anthropic

client = anthropic.Anthropic()
with open("/path/to/document.pdf", "rb") as f:
    file_upload = client.files.upload(file=("document.pdf", f, "application/pdf"))

source = {"type": "file", "file_id": file_upload.id}
```

Amazon Bedrock and Google-managed Google Cloud accept only base64 PDF sources; Microsoft Foundry needs a Hosted on Anthropic deployment for `file_id`.